The `--message` flag of the `ant` CLI adds one message to a Claude Messages API request sent with `ant messages create`. It sits alongside `--model` and `--max-tokens`, and it can be repeated when the request has several messages. As an alternative to flags, the command accepts the request body as YAML on standard input.

```bash
ant messages create \
  --model claude-opus-5-6 \
  --max-tokens 1024 \
  --message '{"role": "user", "content": "Hello, Claude"}' \
  --message '{"role": "assistant", "content": "Hello!"}' \
  --message '{"role": "user", "content": "Can you describe LLMs to me?"}'
```